# Worked example: two proxy failures while Claude Code reads an artifact

Maren starts Claude Code with `HTTPS_PROXY` set and asks Claude to read an artifact. The read fails with a message saying that the proxy refused the connection. Claude Code shows this kind of message when an artifact read goes through the proxy in `HTTPS_PROXY` or a related variable and the proxy doesn't open a tunnel to the artifact's content host.

**First failure.** Where an HTTP status would normally appear, Maren sees `unreadable reply`. That text, like any other text ending in `readable reply`, means that the server at the proxy address did not respond with an HTTP status line. Two checks follow: whether the address is an HTTP proxy, and whether the proxy is running. Maren finds a wrong address in the variable and corrects it.

**Second failure.** The next attempt reaches the real proxy and produces a status:

```text
artifact content fetch failed (proxy refused the connection: HTTP 403)
```

From the same shell, she probes the proxy, using her own proxy URL in place of the example one:

```bash
curl -x http://proxy.example.com:8080 -I https://api.anthropic.com
```

On Windows PowerShell she would run `curl.exe`. The probe succeeds, so the refusal is specific to the artifact host. Had it failed the same way, the proxy setup would have needed repair first.

**Resolution.** Her network permits direct connections to the artifact host, so she adds `.frame.claudeusercontent.com` to `NO_PROXY`, which bypasses the proxy for that host. She avoids the shorter `.claudeusercontent.com`, because it would also bypass the proxy for `bridge.claudeusercontent.com`, a host that organizations with IP allowlisting need to keep on the proxy.